# Anatomy of a rate-limited response from the Compliance API

Anthropic's Compliance API, the endpoints under `/v1/compliance/*`, allows 600 requests per minute for each parent organization. Going over that number inside a 1-minute window produces a response like this one:

```http
HTTP/1.1 429 Too Many Requests
date: Tue, 21 Apr 2026 14:38:02 GMT
retry-after: 25
anthropic-ratelimit-requests-limit: 600
anthropic-ratelimit-requests-remaining: 0
anthropic-ratelimit-requests-reset: 2026-04-21T14:38:25Z
```

The JSON body sets `error.type` to `rate_limit_error`. Its message begins "Compliance API rate limit of 600 requests per minute per parent organization has been exceeded" and ends by asking you to quote the `request-id` response header when contacting Anthropic support.

The three `anthropic-ratelimit-requests-*` headers are not special to errors. Responses carry them once the key authenticates, so a client can ease off early. The `-limit` header gives the per-minute budget, `-remaining` gives what is left in the current window, and `-reset` is an RFC 3339 timestamp for the moment the full budget returns. They normally describe the shared budget, but Security posture and the remote session list with `order_by=updated_at` can report their own limit instead.

Compare the two clocks above. The reset falls at 14:38:25, which is 23 seconds after the `date` header, yet `retry-after` says 25. The gap exists because `retry-after` might include a small safety margin, and `retry-after` is the value to obey. If an intermediary removed that header, use exponential backoff: wait 1 second, then keep doubling to a ceiling of 60 seconds.

After the wait, a paginating client repeats the request with an unchanged cursor, the marker of its position in the results. The 429 delivered no data, so the position recorded after the last successful page still points at the next unread page.